**Case walk-through: making a product-description generator cheaper to run**

A retailer's Claude-powered app writes product descriptions, and an existing eval scores them. The scores are satisfactory, but the team wants to spend less. This is a legitimate goal for hill-climbing, the practice of improving an app in rounds against a fixed eval. Raising the quality score is the usual aim, and lowering cost or latency with quality held steady is just as common.

**One round.** The eval runs. The failures are read, and this means opening the transcripts of the individual cases instead of inferring a cause from the summary statistics. A change is made in the codebase, and the eval runs again.

**What the team sees.** In the `/claude-api hillclimb` workflow, the assistant posts one short chat update for the round: what it ran, the score, and what it will try next. A team member who wants the full picture opens `report.html` and `narrative.md`, where the detailed results are kept.

**When the loop ends.** Rounds repeat until the score stops moving or the budget runs out. Suppose that here the cost figure flattens while budget remains, and the team chooses to stop.

**What gets reported.** Over the rounds, the assistant read many cases, and the app improved on them. That improvement describes how the work proceeded, and it is not the outcome. The figure that counts is the test-set delta versus the starting point: how far the test-set numbers moved from where the app began. Because the goal was lower cost with quality holding, the team looks at both the change in cost and the quality score.